**Why are there suddenly three message param types?**

After upgrading my Anthropic SDK to the release that uses Claude API version `2026-10-21`, I see `UserMessageParam` and friends. Did the request format change?

**Answer:** The requests didn't: the SDK sends messages with the same fields and values it did before. What changed is the typing. `MessageParam` used to be a single type covering every role, and it's now a union with one member per role: `UserMessageParam`, `AssistantMessageParam`, and `SystemMessageParam`.

The beta type follows the same pattern. `BetaMessageParam` is divided into `BetaUserMessageParam`, `BetaAssistantMessageParam`, and `BetaSystemMessageParam`. In Python, a dict literal like `{"role": "user", "content": "Hello"}` needs no edit, and in TypeScript a literal that names its role type-checks as before.